An analyst at a logistics firm is asked by her director whether an AI assistant linked to Zoho Analytics would only look things up or could also do more with the company's analytics. She needs an accurate answer for the next team meeting.

She finds it in the Claude marketplace, on the Zoho Analytics Cloud listing. The listing describes the Zoho Analytics MCP connector, which lets AI assistants work with business data through natural language, and says of it: "With the required permissions, it can query, analyze, and manage data and analytics resources."

Her answer therefore has two parts. According to the listing, the connector's abilities extend to three actions, which are querying, analyzing and managing, and they apply to both data and analytics resources. The listing also attaches a condition: the connector can do these things provided that it has the required permissions.